# Code review: a shell script that lists Claude API service accounts

The submitted script calls the beta List Service Accounts endpoint once:

```bash
curl "https://api.anthropic.com/v1/organizations/service_accounts?limit=500&page=2" \
    -H "Authorization: Bearer $ADMIN_API_KEY"
```

**Credential.** The variable holds an Admin API key, and `GET /v1/organizations/service_accounts` does not accept those. The bearer value has to be an OAuth access token with the `org:admin` scope.

**Page size.** A `limit` of 500 is out of range. The parameter has a minimum of 1 and a maximum of 100, and leaving it out gives 20 results per page.

**Page number.** The `page` parameter is not a numeric index. It takes the opaque string that a previous response returned in `next_page`. The first request should omit it, and the script should keep requesting until `next_page` is null.

**Headers.** Omitting `anthropic-version` is allowed, because that string header is optional, as is `anthropic-beta`, an array of AnthropicBeta values. The reference call does send the version header, and it is a good starting point for the rewrite:

```bash
curl https://api.anthropic.com/v1/organizations/service_accounts \
    -H 'anthropic-version: 2026-10-21' \
    -H "Authorization: Bearer $ANTHROPIC_API_KEY"
```

Despite its name, `ANTHROPIC_API_KEY` must contain the `org:admin` OAuth token in this call. Append `?limit=100` to get the largest page the endpoint allows, then add `&page=` with each cursor received.